**`OpenTelemetryOptions.fromEnv()` in the Anthropic Java SDK**

`OpenTelemetryOptions.fromEnv()` gives you a starting point for customizing OpenTelemetry options in code while keeping the options that the client's `fromEnv()` read. Call `toBuilder()` on the result, change what you need, build it, and pass the new object to `.openTelemetry(...)` on the Anthropic Java client builder. Here only the tracer provider (the object that creates spans) is set in code:

```java
var envOptions = OpenTelemetryOptions.fromEnv();
var client = AnthropicOkHttpClient.builder()
    .fromEnv()
    .openTelemetry(envOptions.toBuilder()
        .tracerProvider(tracerProvider)
        .build())
    .build();
```